A Claude Enterprise owner who must sign a member out but has no Admin API key can do it from claude.ai. The effect matches the beta API endpoint `POST /v1/organizations/users/{user_id}/sign_out`: the same sessions, trusted devices, and OAuth tokens end, and the same push-notification registrations are removed. For the owner's own sessions, the route is account settings in claude.ai instead. For other members, it is the **Sign out everywhere** action, found on the Members page of organization settings.